**Automatic in the cloud, fetched by a helper on your host**

Skills arrive without any developer action when a Claude Managed Agents (beta) session runs in a `cloud` environment. On infrastructure that you host, something on your side must pull down the skills that Anthropic stores, and they end up under `{workdir}/skills/`. The fetch works only when both a `client` and a `session_id` are available. In a `self_hosted` environment the SDK components that carry it out are `AgentToolContext` and `EnvironmentWorker`.